A freelance web developer has agreed to let a pottery studio take card payments on its site. She already writes code with Claude and wants help that is tied to the payment provider the studio chose, Stripe.

The Stripe plugin is built for this job. It is listed in the Claude plugin marketplace on claude.com, at https://claude.com/marketplace/plugins/stripe. According to the listing, the plugin connects Claude to Stripe's MCP server, and that connection enables AI-assisted payment integration development, meaning the work of building Stripe payments into a site or app with Claude's help.

Her route is to open the listing and install the plugin. The page also has a "View source" link for the plugin source. With the plugin in place, she can ask Claude about Stripe best practices as she implements the studio's payment flow.